**How do I make sure one particular session doesn't wake up after upgrading self-hosted Claude Managed Agents? Someone on my team paused it by itself back on 0.14.0.**

Pause the agent that the session belongs to, and do it before you upgrade. A session that was paused individually in 0.14.0 can run again on the new release, so the existing pause isn't something to rely on.

The agent-level pause is broader than what your teammate did: it stops all of that agent's sessions. If the same agent has other sessions that people are still using, those stop as well, so look at what else the agent is running before you pause it.